Fixing the wording in a dashboard that Claude built takes three steps: turn on editing, retype the title or caption, and save. Dashboard artifacts come from Claude Data, on paid plans. An animation artifact handles saving on its own, storing changes to the on-screen text while the user retypes it (Claude Motion is in beta on Team and Enterprise). The control to open for those animation text edits is called Tweaks.